JSON-RPC sets aside the codes `-32000` through `-32099` for server errors that each implementation defines for itself. A meaning fixed by a protocol does not belong in that block. On this ground, the Model Context Protocol (MCP) proposal SEP-2164, dated 2026-01-28, declined to keep `-32002` (RESOURCE_NOT_FOUND), which falls inside the range, as the code for a missing resource. The proposal standardized on Invalid Params, `-32602`, for a requested resource that does not exist.